**Seeing a workspace role change in the compliance feed**

A change to someone's role in a workspace shows up in the Claude Compliance API as an item whose `type` is `workspace_role`, with `previous_value` and `current_value` strings beside it. The only other `type` such an item can have is `unspecified`. These items make up the optional `updates` array of the `platform_workspace_member_updated` activity from `GET /v1/compliance/activities`, which identifies the member by the tagged ID in `user_id` and the workspace by `workspace_id`.